Two developers building a market research product want Claude to work unattended on long assignments while customers watch progress in a browser. Their backlog is filling with plumbing: an agent loop, an isolated place to run work, a tool set and a live feed of events.

Claude Managed Agents supplies those pieces as a service. Launched in beta on April 8, 2026, it is a fully managed agent harness, the machinery that runs Claude as an autonomous agent. It comes with secure sandboxing, built-in tools and server-sent event streaming, which fits the live progress view. The team works through the API in three activities: creating agents, configuring containers and running sessions. At the beta launch, every Claude Managed Agents endpoint required the beta header `managed-agents-2026-04-01`, so it belonged on all three kinds of call.